How long each pending item has been waiting is the detail Claude is asked to report when a user says "what am I waiting on". To answer, Claude reads the part of `TASKS.md` headed `## Waiting On` and notes the wait for every entry. This instruction is one of the interaction rules in the task-management skill of the productivity plugin, published in Anthropic's anthropics/knowledge-work-plugins repository.